A finance team's developer has a dozen Skills available but wants the reporting agent to load only two of them. His older code simply listed `'Skill'` among the allowed tools.

The `skills` option of the Claude Agent SDK for TypeScript controls which Skills are loaded into the main session. Version 0.2.120 added it, matching the Python SDK, with the type `string[] | 'all'`. An array selects particular Skills (the names here are his own):

```ts
skills: ['monthly-report', 'variance-check']
```

The string form loads every Skill:

```ts
skills: 'all'
```

His old approach should go as well. Version 0.2.133 deprecated passing `'Skill'` in `allowedTools` and named the `skills` option as the replacement, so he removes that entry and sets `skills`.